Least privilege is the Zero Trust principle of granting only the minimum access necessary for a specific task. Anthropic's guide on Zero Trust for AI agents illustrates it with a database administrator, who doesn't need access to the email server. By constraining what each identity can access, organizations contain the blast radius of any single compromise, meaning how far the damage from that compromise can spread.